Turning a user's question into a final text answer takes three steps at Level 3 (summary indexing plus re-ranking) of the Claude Cookbook's retrieval augmented generation (RAG) guide from July 2, 2024. Re-ranked context is fetched, a single prompt is built from that context and the question, and Claude's reply is extracted as text. The first and last steps look like this in the guide's Python code:

```python
documents, context = retrieve_advanced(query, db)
# build one prompt, then call client.messages.create(...)
return get_text(response)
```

The function that performs these steps takes a query string and a `SummaryIndexedVectorDB`, and its name is `answer_query_advanced`.